**Claude Code Q&A: Bash and Vim changes in 1.0.48**

*Claude Code 1.0.48 moved its shell snapshots into `/tmp`, didn't it?*

The move went the other way. Claude Code 1.0.48 took shell snapshots out of `/tmp` and put them in `~/.claude`, and the stated reason was more reliable Bash tool calls. The Bash tool got a second improvement in that release: progress messages, which are based on the last 5 lines of a command's output. Vim mode was extended in 1.0.48 as well, with the addition of the c, f/F and t/T commands.